**Bitmovin connector: impression and query tools**

The Bitmovin connector for Claude includes, among its Observability tools, three that deal with impressions and three that run queries. The impression tools are:

```
observability_analyzeImpression
observability_fetchImpressions
observability_getImpressionOverview
```

The query tools are:

```
observability_query
observability_queryGroupBy
observability_queryTotal
```

All six share the `observability_` prefix that marks the Observability group in the connector's Claude marketplace listing.